**Routing guide: one operator instruction, several Claude models**

A gateway that serves several Claude models through the Claude API has to choose, per request, how to deliver an instruction that arrives mid-conversation. The preferred carrier is a mid-conversation system message, `{"role": "system", "content": "..."}` appended to `messages[]`. Resolve the choice in three steps.

**Step 1: look up the model.** No beta header is needed for any model that has the feature.

| Family | Versions with support |
|---|---|
| Claude Opus | 4.8, 5, 5.5, 5.6 |
| Claude Fable | 5, 5.1, 5.2 |
| Claude Mythos | 5, 5.1, 5.2 |
| Claude Sonnet | 5.5, 5.6 |
| Claude Haiku | 5.5 |

Claude Sonnet 5 is absent on purpose. It does not offer these messages, and requests to it use the top-level `system` field.

**Step 2: look up the platform.** A listed model is half of the answer, because availability also turns on the platform serving it. Key the gateway's decision on the model ID together with the platform. Sending the message and reacting to an error is not the way to find out. Where support is missing, the instruction goes in a `<system-reminder>` block within a user turn, which is forgeable by anything that writes to user-visible input.

**Step 3: apply per-model adjustments.**

- *Claude Sonnet 5.6:* inspect the preceding question. If it requests only the result of a calculation, as in "Number only", a system message right behind it can lead the model to skip thinking and return a wrong answer. Place the text in the user message before the question.
- *Claude Opus 5.6:* after tool results, the message might be ignored unless it names its source. Open with "This app received the following while you were working." or a similar line.